**A quick trial with one key**

Before involving the identity team, Anika, a product manager, wants to see whether the desktop app can reach her company's Claude Platform on AWS workspace. She has a key from the Claude Console and plans to paste it in.

That key won't work with this provider. The API key method of Claude Desktop on 3P (19.9903.0 or later) suits a trial, but it takes a key generated in the AWS Console under **Claude Platform on AWS > API keys**. The key's IAM principal needs `aws-external-anthropic:CallWithBearerToken`, among other IAM permissions.

In **Developer > Configure Third-Party Inference…**, Anika sets **Credential kind** to **Static API key** and enters the key in **AWS API key**, whose configuration key is `inferenceAnthropicAwsApiKey`. An exported configuration file holds that key in plain text, so a rollout to many devices should use AWS sign-in or a helper script that prints a short-term key.